Maximum, 75th Percentile, Median, 25th Percentile and Minimum are five summary rows whose presence Claude must verify when it sets a target company beside 5-10 peers in the final research report. For each company the Word table shows Ticker, Market Cap, Revenue Growth, EBITDA Margin, P/E for the next twelve months (NTM), and EV/Revenue and EV/EBITDA on both last-twelve-months (LTM) and NTM bases. This is the Comparable Companies table, which the initiating-coverage skill in Anthropic's financial-services repository flags as critical in Task 5.